**Q: As a reviewer, I want to know what the S&P Global `earnings-preview-single` skill double-checks before the report is built. What is on the list?**

Phase 6 of the skill, which ships in the S&P Global plugin in Anthropic's financial-services repository, has Claude run four cross-checks:

1. Every segment year-over-year figure has the actual prior-year row in `segments.csv`. If it does not, the figure is marked "y/y not available."
2. All stock return base dates are identical across tickers.
3. Any multi-step calculation is verified by re-summing its components. For example, the last-twelve-months (LTM) EPS sum must match its 4 quarterly values.
4. All verbatim quotes in `transcript-extracts.txt` are exact copy-pastes, not paraphrases.

The plugin's README still tells users to always verify LLM-generated outputs for correctness.